**Skills as a plugin in the Claude for Government admin portal**

A plugin in the Claude for Government admin portal lets administrators distribute skills to many Claude Desktop users. An administrator adds the skills as a plugin, and the same skills go either to everyone in the tenant or to everyone in one organization. This remains possible even though projects in Claude Desktop connected to Claude for Government are stored per device and aren't shared between people.